Personal keys and service account keys are Claude API key types that depend on their owner's workspace access. A personal key belongs to a user, and a service account key belongs to a service account. Either type stops working in a Claude Platform workspace shortly after its user or service account is removed from that workspace. Removing the user who created a service account key does not disable it, and the key keeps working.